**Customizing the memory export prompt for Claude**

Anthropic's recommended memory export prompt, which a user runs in their current AI service to gather memories for import into Claude, doesn't have to be sent as written. The user can edit it to exclude any sensitive information before the import. A second option depends on the other service: if it supports generating files, the user can also ask it to export the memory as a Markdown file and save that copy for their records.